**Q: I'm reviewing a pull request that adds streaming to our Claude API client, and I want something authoritative to check the event handling against. Where do I look?**

Use the streaming page, `https://platform.claude.com/docs/en/build-with-claude/streaming.md`. It documents three things that map onto your review. The streaming event types let you verify that the handler accounts for the events the Claude API sends. The SDK streaming examples give you reference code to compare with the pull request. The streaming best practices give you grounds for review comments beyond basic correctness. Docs URLs that end in `.md` return Markdown, so you can also fetch the page with `curl` and read it in your terminal beside the diff.